**Q: Our team is split between PowerPoint and Google Slides. I've heard that decks from the Moda plugin for Claude can go to either one. True?**

Yes, that is right. Moda's listing in the Claude marketplace says the plugin creates "Presentations that export natively to PowerPoint or Google Slides." Both formats are named as export destinations, so a deck that Claude builds with Moda can be sent to PowerPoint for one half of your team or to Google Slides for the other. Presentations are the first item in the listing's set of things the plugin can create, and its tagline opens with "Fully editable PowerPoints." The plugin's tool list also includes a tool named `export`.